"Explain my build failure" is the single button on a small developer tool. Most people paste the last few dozen lines of a log, but now and then someone drops in the whole output of an all-night job. The tool forwards everything to the Claude API, so a handful of pastes dominate the monthly spend.

This is unbounded user-supplied input, and the cost lever for it is token counting used as an ingestion gate. The application counts the tokens in the pasted log before it sends the text to Claude and compares the count with a limit that the developer picks. Logs under the limit go through. For larger ones, the application decides what happens, such as asking the user to paste only the failing step. Token counting, as part of input-token hygiene, is a free win: a lever that lowers spend without lowering output quality.